To work out which IAM permission a vault call needs on Claude Platform on AWS, start with its path and method. Against the collection `/v1/vaults`, `POST` requires `CreateVault` and `GET` requires `ListVaults`. For a single Claude Managed Agents vault at `/v1/vaults/{id}`, reading with `GET` takes `GetVault`, modifying with `POST` takes `UpdateVault`, and removing with `DELETE` takes `DeleteVault`. Archiving happens at `POST /v1/vaults/{id}/archive` and has its own action, `ArchiveVault`.